A `cache_control` breakpoint can be placed on a `compaction` block in the Claude Messages API. That block holds the summary written by threshold compaction, the beta feature (header `compact-2026-01-12`) that summarizes older context automatically once input tokens reach a trigger. Adding `"cache_control": {"type": "ephemeral"}` to the block, inside its assistant message, makes prompt caching store the summarized content.

```json
{
  "type": "compaction",
  "content": "[summary text]",
  "cache_control": { "type": "ephemeral" }
}
```